**Prompt caching on document blocks**

Claude API prompt caching works on document blocks in a user message as well as on text. Add `cache_control` to the last document and place the question after it. In this Python example, `POLICY` and `WARRANTY` hold a store's returns policy and warranty:

```python
content = [
    {"type": "document",
     "source": {"type": "text", "media_type": "text/plain",
                "data": POLICY}},
    {"type": "document",
     "source": {"type": "text", "media_type": "text/plain",
                "data": WARRANTY},
     "cache_control": {"type": "ephemeral"}},
    {"type": "text", "text": "Can I return opened headphones?"},
]
messages = [{"role": "user", "content": content}]
```

That single marker caches both documents.